An Owner told the newsroom that quicker replies from Claude in Slack were now permitted, yet Lena, an editor on deadline, sees the same pace in every new thread. She goes looking for a channel option that would make the breaking-news channel always quick.

No such option exists. In Claude Tag, allowing fast mode (faster output at a higher cost per token) only makes it available. Every session still starts at standard speed until someone turns fast mode on for it, and no per-channel setting starts sessions in fast mode.

Lena can do it herself. Any member who can message Claude in a channel can turn fast mode on for a thread there by sending:

```
@Claude !fast
```

The command applies to that thread, so the next urgent story in a new thread needs its own `!fast`.